A workspace with 30-day retention enabled can call Claude models that require data retention through the Claude API. Without it, an organization whose legacy zero data retention (Legacy ZDR) arrangement does not cover such a model gets an error. The setting is not scoped to a single model. Once it is on, it applies to the workspace's requests to every model, including models such as Claude Opus 5.5 that do not require retention.